An agent that renews library loans drives a web page through Claude's browser use tools, `browser_toolset_20260801`. On a developer's laptop it works, but on a very large display each screenshot is refused when the code hands it back.

With `browser_toolset_20260801` and the computer use equivalent, `computer_toolset_20260801`, a screenshot over the model's limits is rejected when returned as a `tool_result`, the block that carries a tool's output to Claude. It is not resized. Earlier computer tool versions downscale it like any other image.

Under any version, the code should resize the screenshot first to the largest aspect-preserving size that fits: 2576 px and 4784 visual tokens for Claude 4.7 and later, 1568 and 1568 for other models. Each click point Claude returns is then scaled back to the screen with `x * screen_width / resized_width`, and the same for y.